An escape-room operator runs a hint-giving agent on Managed Agents. The puzzle solutions sit in the agent's instructions and in its memory documents, and the developer deploys all of it with the Anthropic Terraform provider (in beta). A new hire who hopes to play the rooms unspoiled has just been given access to the Terraform state, and asks whether the answers show up there.

They do. State is Terraform's record of what you configure, and for Managed Agents resources it holds these in plain text: agent system prompts, custom tool schemas, memory content, and skill files written as `content`. A skill file given as `source`, a path on disk, leaves only its hash.

Two kinds of value stay out: vault credential secrets and a deployment's GitHub repository token. They are write-only arguments, which Terraform sends to the API but never stores in state or plans.